**A batch URL ending in `/results`**

The address `https://api.anthropic.com/v1/messages/batches/msgbatch_013Zva2CMHLNnXjNJJKqJ2EF/results` has two parts: the URL used to retrieve the batch `msgbatch_013Zva2CMHLNnXjNJJKqJ2EF`, and the suffix `/results`. It is where that Message Batch's results are requested from the Claude API. The sample response of `GET /v1/messages/batches/{message_batch_id}` (Retrieve a Message Batch, beta reference) supplies it as the value of the `results_url` field.